Browsing for plugins without leaving Claude Code starts with one command, typed in an interactive session:

```
/plugin
```

One tab of the panel shows a searchable list of the plugins offered by your marketplaces (plugin catalogs), including Anthropic's official `claude-plugins-official` when it has been added. That tab is called **Discover**.